`anthropic_workspace_rate_limits` is a data source in the Anthropic Terraform provider, which is installed from the address `anthropics/anthropic` and is in public beta. It lists the rate-limit entries of a single workspace. One argument is required: `workspace_id`, a String holding the ID of the workspace. The results come back in `items`, a read-only list.

```hcl
data "anthropic_workspace_rate_limits" "example" {
  workspace_id = "<workspace ID>"
}
```